**Q: What is `OfTool` for? It appears whenever people register Claude tools in Go.**

`OfTool` is the field of `anthropic.ToolUnionParam` that holds a pointer to your tool definition. The Anthropic Go SDK needs this wrapper because the `Tools` field of `anthropic.MessageNewParams` takes `[]anthropic.ToolUnionParam`, while you describe each tool as an `anthropic.ToolParam` with `Name`, `Description` and `InputSchema`.

```go
toolParams := []anthropic.ToolParam{
	{
		Name:        "get_coordinates",
		Description: anthropic.String("Accepts a place as an address, then returns the latitude and longitude coordinates."),
		InputSchema: GetCoordinatesInputSchema,
	},
}
tools := make([]anthropic.ToolUnionParam, len(toolParams))
for i, toolParam := range toolParams {
	tools[i] = anthropic.ToolUnionParam{OfTool: &toolParam}
}
```

`GetCoordinatesInputSchema` is an `anthropic.ToolInputSchemaParam` that you build yourself. Pass the converted slice as `Tools: tools` in the request.